Scan changes, one of the jobs of the Claude Security plugin for Claude Code, is a security review of the diff. It reports only flaws that the change takes part in, and everything else is left to a scan of the codebase. Effort is the setting for how much work a scan does, and for a feature-sized change the plugin's README advises choosing `high` effort.